**I've always assumed Code with Claude had been held in London before 2026. Wasn't the 2026 event a return visit?**

No, 2026 was planned as London's first time. According to Anthropic's announcement of March 18, 2026, Code with Claude, the company's developer conference, had launched in San Francisco the year before. Anthropic wrote: "After launching in San Francisco last year, we're also bringing Code with Claude to London and Tokyo for the first time." Of the three cities on the 2026 schedule, San Francisco was therefore the only one returning as a host, while London and Tokyo were both new additions.